**Does an image within Claude's limits arrive completely unchanged?**

An 800×600 picture is small enough for any Claude resolution tier and is not resized, yet the image Claude perceives measures 812×616. Twelve empty columns were added on the right and sixteen empty rows at the bottom, bringing each side up to the next multiple of 28 px. Resized images get the same treatment, which is how 924×1307 turns into 924×1316. The picture itself occupies only the area it had before the additions, which hold no content. This step is called padding.